`/v1/organizations/telemetry_destinations/{destination_id}` addresses one telemetry destination, an OpenTelemetry destination registered for the organization, in the Claude API's beta Organization reference. `GET` reads its configuration, state and most recent delivery results. `POST` changes its settings, its state or which workspaces it covers. `DELETE` deletes the destination together with its workspace list.

```
GET    /v1/organizations/telemetry_destinations/{destination_id}
POST   /v1/organizations/telemetry_destinations/{destination_id}
DELETE /v1/organizations/telemetry_destinations/{destination_id}
```